**Lab exercise: the life cycle of a throwaway workspace**

This exercise uses the Anthropic Python SDK and the Claude Platform Admin API to create a workspace, find it in a listing and archive it. A workspace is a container that separates one project's API usage within an organization.

**Setup.** Export an Admin API key as `ANTHROPIC_API_KEY`. The client needs no arguments. If you prefer an access token with the `org:admin` scope, set `ANTHROPIC_AUTH_TOKEN` and unset `ANTHROPIC_API_KEY`, because the SDK and the `ant` CLI both send the API key whenever the two are present.

```python
import anthropic

client = anthropic.Anthropic()
workspaces = client.organization.workspaces

scratch = workspaces.create(name="Lab scratch")
print(f"created {scratch.id}")

for ws in workspaces.list(limit=10, include_archived=False):
    print(f"{ws.id}: {ws.name}")

archived = workspaces.archive(scratch.id)
print(f"archived_at: {archived.archived_at}")
```

**What to observe.**

- In an organization with more than ten active workspaces, the loop prints more than ten lines. `limit` controls page size, and iteration continues across pages.
- The default workspace is absent from the output. List Workspaces returns it only when `include_default=true` is passed.
- `archive` receives the `wrkspc_` ID as its positional argument, and the workspace that it returns carries `archived_at`.

**Caution.** Run the last call only against the scratch workspace. There is no way to undo an archive. Developer API keys created for the workspace are all archived within seconds, and keys scoped to the organization lose the ability to act in it.

**Extension.** Students working in another language start from `client.organization().workspaces()` in Java or Rust, `$client->organization->workspaces` in PHP, or `client.Organization.Workspaces` in C# or Go.